**Setup in the Claude Desktop account menu**

**Setup** is an entry in the account menu at the bottom of the Claude Desktop sidebar. Once the app has started on a third-party inference configuration that you applied, clicking **Setup** reopens the in-app configuration window. The entry is conditional: the menu leaves it out when a managed profile supplies the configuration, and also when a bootstrap server supplies it.